**Self-hosted sandboxes and file mounting in Claude Managed Agents**

A self-hosted sandbox in Claude Managed Agents (beta, header `managed-agents-2026-04-01`) is an environment on your own infrastructure where a worker runs a session's tool calls. Anthropic doesn't mount files into it, and it doesn't mount GitHub repositories either. Any content that belongs to one particular session, such as an input CSV or a repository at a given commit, reaches the sandbox only when your own code stages it there.